Priya, an HR coordinator, has found the right policy page in a company-wide search, but she only has its ID and a short preview. She wants the whole text to read.

The Glean API reference in the enterprise-search skill, part of Anthropic's claude-tag-plugins repository, covers this with the `getdocuments` endpoint. The request lists the document ID in `documentSpecs` and asks for full text with `"includeFields": ["DOCUMENT_CONTENT"]`, because real Glean omits content unless it is requested.

```bash
curl -sS "${GLEAN_BASE_URL}/rest/api/v1/getdocuments" \
  -H "Authorization: Bearer ${GLEAN_API_TOKEN}" \
  -H "Content-Type: application/json" \
  -d '{"documentSpecs": [{"id": "12345"}], "includeFields": ["DOCUMENT_CONTENT"]}' \
 | jq -r '.documents["12345"] |
      if .error then "ERROR: \(.error)"
      else .content.fullTextList | join("\n")
      end'
```

The jq filter looks up the entry under `.documents["12345"]`. If that entry has `.error` set, it prints `ERROR:` followed by the message. Otherwise it joins the text segments in `content.fullTextList` with newlines, which gives Priya the document in reading order.